# Troubleshooting MCP Extension Identifiers and Status

These entries concern Model Context Protocol (MCP) extensions, the optional additions to the specification defined by SEP-2133 (created 2025-01-21).

**An identifier like `websocket-transport` was called invalid, though it looks like a `_meta` key.**
Extension identifiers follow the MCP `_meta` key rules with the exception that the prefix is mandatory. The required shape is `{vendor-prefix}/{extension-name}`, so a complete identifier looks like `com.example/websocket-transport`.

**Two authors picked the same identifier.**
Vendor prefixes are meant to prevent this. Each author SHOULD use the reverse of a domain name that they own or control, in the style of Java packages. The owner of `example.com` would write `com.example/`.

**It is unclear whether an extension is official.**
Official extensions use the `io.modelcontextprotocol` vendor prefix and live at https://github.com/modelcontextprotocol/, where MCP maintainers develop and recommend them.

**An extension is hosted in the MCP organization but says it is not official.**
It is probably experimental. Experimental extensions are maintained within the organization so that Working Groups and Interest Groups can prototype and collaborate on ideas, and they have not yet been officially accepted.

**SEP-2133 and the current specification disagree.**
Follow the current MCP specification and its changelog, which are authoritative. SEP-2133, Peter Alexander's Standards Track proposal titled "Extensions" (PR #2133), has Final status and is preserved as a record of the accepted design. Changes to the protocol after finalization were never folded back into it.